A freelance translator quotes jobs by length. A client has sent a long document, and he needs to know how many pages it has and get its words into one string. The quick start of Anthropic's `pdf` skill, found in the anthropics/skills repository, does both in a few lines with the Python library pypdf.

```python
from pypdf import PdfReader, PdfWriter

# Read a PDF
reader = PdfReader("document.pdf")
print(f"Pages: {len(reader.pages)}")

# Extract text
text = ""
for page in reader.pages:
    text += page.extract_text()
```

`PdfReader("document.pdf")` opens the file. The reader exposes its pages as `reader.pages`, so `len(reader.pages)` is the page count. Text is extracted one page at a time, which is why the loop calls `page.extract_text()` on each page and appends the result to `text`. At the end the translator has the number of pages and the collected text.